`downloads.claude.ai` supplies the VM workspace bundle and the Claude CLI binary to Claude Desktop on third-party (3P). When it's unreachable, a device that hasn't yet downloaded those two components can't start chats, tasks, or Code sessions. App updates often change one or both, and the app then pulls the new versions from that same host. Devices set up with the offline installer variant aren't affected, since its installer package includes both components.